After Claude calls `web_fetch` (a server tool) alongside a client tool, the Claude API waits for the client side before fetching. Two conditions get the turn moving. The request keeps its original `tools` array, since removing `web_fetch` yields a 400 that ends ``but no `web_fetch` tool was provided``. The new user message answers every `tool_use` block in that response and holds nothing else, as here:

```json
{"type": "tool_result", "tool_use_id": "toolu_01PjgRJLbXrXEMZwDNYLnBqk", "content": "..."}
```

That answer format is the `tool_result` block.